`@zoom/videosdk-react`, the React SDK for the Zoom Video SDK, is installed in two steps according to the React Hooks reference in the Zoom plugin for Claude. The first command adds `@zoom/videosdk`, and the second installs the React package from a GitHub release tarball, version v0.0.1.

```bash
npm install @zoom/videosdk
npm install https://github.com/zoom/videosdk-react/releases/download/v0.0.1/zoom-videosdk-react-0.0.1.tgz
```

Two prerequisites are listed: React 18+, and a Zoom Video SDK account with credentials.